The Outsider Test is an exercise in Claude Academy's AI Capabilities and Limitations course that maps where an AI model's knowledge is well-stocked or thin in your own domain. You pick a task, then write down two mainstream, well-documented, stable topics; two topics that are niche, local, recent, or rapidly evolving; and one default assumption that outsiders to your field often get wrong. With that list you run three probes: coverage, staleness, and default assumptions.